A parent-organization Compliance API key can read the Access Transparency transparency log of any enrolled child organization. The transparency log, which is in beta, is an append-only, signed record of Access Transparency events that Anthropic maintains for each organization with Access Transparency enabled. To choose which child's log a request reads, the caller passes the `organization_id` parameter along with the parent key. Because that parameter selects the child, a single parent key is enough to verify the logs of all enrolled child organizations.